**A requested capability grant is not proof of an active one**

An admin can request a capability grant for a role-based access control (RBAC) custom role, and can also remove it. Both actions reach the Claude Compliance API activity feed, served by `GET /v1/compliance/activities`, under one type: `rbac_role_grant_updated`. Someone reading the feed should treat the entry as evidence of what the admin changed on the role and nothing more. Whether the grant is in effect on the role right now is reported separately from this activity.